After copying a sample agent into his team's own repository, Bilal notices a new generated file full of identifiers. The sample ignored it, and he is unsure whether his team should check it in.

The file is `claude-lock.json`, from the Sentry triage quickstart for Claude Managed Agents. When `setup.sh` runs `ant apply`, the command creates the agent, the environment and the vault, and records their IDs in `claude-lock.json`. The scheduling script `deploy.py` reads those IDs from it.

The anthropics/claude-quickstarts repository ignores the file because every reader creates their own resources. Its advice for other codebases is the opposite: "In a project of your own, commit it." Bilal's team now has a project of its own, so he commits the file.